**Q: My Python Agent SDK job runs unattended, so I use `bypassPermissions`. The sandbox is enabled, which keeps everything contained anyway, doesn't it?**

Not while `allowUnsandboxedCommands` is enabled, and that sandbox option defaults to `True`. It lets the model request to run a command outside the sandbox by setting `dangerouslyDisableSandbox: True` in the tool input. When `permission_mode` is `bypassPermissions` as well, the model can autonomously execute commands outside the sandbox without approval prompts, apart from the actions that no mode auto-approves. The combination effectively allows the model to escape sandbox isolation silently, and those commands have full system access.

Avoid the pairing by setting the option to `False`, or use `permission_mode="default"` with a `can_use_tool` handler that validates these requests.

```python
sandbox = {"enabled": True, "allowUnsandboxedCommands": False}
```